**Q: Our Zoom setup has subaccounts, and I need to work with their voicemails. Which classic scope is meant for that, and what comes with it?**

Look at `phone_voicemail:master`, which is described as "View and manage subaccounts' call voicemails". The Zoom plugin's `classic-scopes.md` reference, part of Anthropic's `knowledge-work-plugins` repository, associates six APIs with this classic OAuth scope:

- Download a phone voicemail
- Delete a voicemail
- Get user voicemail details from a call log
- Get voicemail details
- Get account voicemails
- Get user's voicemails

Update Voicemail Read Status is absent from that list. It appears under `phone_voicemail:write` and `phone_voicemail:write:admin`.